**`timeout` on the client and on one request (Anthropic Python SDK)**

`timeout` replaces the 10-minute default that the Anthropic Python SDK applies to non-streaming requests. Given to the `Anthropic` constructor, it becomes the default for all requests. Given to `with_options()`, it overrides the value for that request only.

```python
from anthropic import Anthropic

client = Anthropic(timeout=20.0)  # 20 seconds for all requests

client.with_options(timeout=5.0).messages.create(
    max_tokens=1024,
    messages=[{"role": "user", "content": "Hello, Claude"}],
    model="claude-opus-5-6",
)
```

In this example the greeting request uses `5.0`, while other calls on the client keep 20 seconds.